Users of a debugging agent may want a note as the work begins and another once it finishes. On a supported model such as Claude Fable 5.2, you get more of these notes, called progress updates, by stating when they should appear. Before the first tool call and at the end are two examples of such moments. That instruction belongs in the system prompt. To see the text, the Messages API request also needs `thinking.display` set to `"updates"` and the beta `thinking-display-updates-2026-08-18`.